**Q: My Claude Agent SDK code grabs the very first message from the stream to read session metadata, since init always comes first. After I added a startup hook, it broke. Is that a bug?**

No, the assumption is what failed. The Claude Agent SDK delivers session metadata in a `SystemMessage` whose `subtype` is `"init"`, but that message is not guaranteed to open the stream. If a `SessionStart` or `Setup` hook runs during session startup, the lifecycle messages for that hook are yielded ahead of `init`. With your new hook in place, the first item is a hook lifecycle message.

Identify the message by its content instead of its position: iterate the stream and read the metadata when you reach the system message with subtype `"init"`. That approach works whether or not startup hooks are configured.